`anthropic-version: header is required` is the message of a 400 `invalid_request_error` from the Compliance API on Claude Platform. It means that the request left out the `anthropic-version` header altogether. Not every Compliance API endpoint answers with this message; only some do, and the Security posture endpoint is one of them.

```text
anthropic-version: header is required
```

To fix it, set `anthropic-version` to one of the available API versions, do so on every request, and then resend the call that failed.